**Contributing to MCP without writing a fix**

A person does not need a patch in hand to be useful to the Model Context Protocol (MCP) project. One option is to find a problem that somebody else has already reported and check whether it can be triggered again. MCP lists this work, reproducing reported bugs, among its other ways to help, next to reviewing proposals, testing SDK release candidates and writing conformance scenarios.